**Filling `data/` with a CA and a server certificate in one command**

One run from the deployment directory can produce both the certificate authority (CA) and the proxy's server certificate for a Claude Enterprise MCP tunnel on Docker Compose. The files land in `data/`, and a CA that already sits in that directory is kept. You need a token from an Owner, which you paste when `Setup token: ` appears:

```bash
(
  printf 'Setup token: '; read -rs API_TOKEN; echo
  export API_TOKEN
  docker compose run --rm -T -e API_TOKEN setup </dev/null
)
```

This path, which uses the beta tunnel certificate API, is the "Setup token" option.